A head of engineering must explain to her board, in one sentence, where the agent's power stops in the release process and how anyone can tell its actions from a person's. Anthropic's AI-native SDLC playbook supplies the sentence as the governing principle of its CI/CD play: the agent may act up to the production gate and cannot pass it.

Three controls enforce it. Branch protection turns anything the agent writes into a PR, with no direct path to main. A production deploy hook, a script that runs before Claude acts, blocks the release until a named release manager authorizes it. Per-environment permission tiers set how much the agent may do on the way to the gate. For attribution, each non-interactive run acts under the agent's own identity, so the pipeline log separates what the agent did from what the engineer who triggered it did.